An accounting assistant asks Claude to build a spreadsheet in one Messages API request. A second request asks it to add a column, and the developer is puzzled that the work seems to start in a clean environment.

The app uses Agent Skills, which are folders of instructions, scripts and resources that Claude can draw on, such as Anthropic's pre-built `xlsx` Skill for Excel. On the Claude API, Skills run in the code execution container, and that environment is isolated. Whenever a request does not name an existing container, a fresh one is created for it.

The clean start is expected behavior. To have the follow-up run in the earlier environment instead of a new one, the developer specifies the ID of the existing container. Without that ID, the second request gets its own new container.